A startup timeout of 15 milliseconds is what a Claude Code self-hosted runner gets from this Helm value, although the default it resembles is 15 minutes:

```yaml
SELF_HOSTED_RUNNER_STARTUP_TIMEOUT_MS: "15"
```

The cause is a difference in units. Duration flags on the command line accept minutes or seconds, while their environment variables count milliseconds, which the `_MS` ending signals. Ten minutes is `--exit-if-unused-min 10` as a flag and `SELF_HOSTED_RUNNER_IDLE_SHUTDOWN_MS=600000` as a variable. Most flags can be set either way; if a setting is given in both forms, the flag takes precedence. This applies to self-hosted environments, in public beta for Team and Enterprise.